**Learning when earlier trials measured their outcomes**

Deciding what a trial will measure is only part of endpoint design, because the protocol also has to say over what period each outcome is assessed. Finished studies in the same condition show which periods were used before. A clinical operations team planning a heart failure study can ask Claude, "Analyze endpoints for completed heart failure trials - what timeframes do they use?" To answer from registry records, Claude needs the ClinicalTrials.gov connector, which a Team or Enterprise organization owner adds under Admin settings > Connectors and an individual user connects under Settings > Connectors.